**Two IDs for Claude Sonnet 3.5, and neither responds**

*Beginner here. A course I bought lists `claude-3-5-sonnet-20240620` in one lesson and `claude-3-5-sonnet-20241022` in another. Am I typing them wrong?*

Your typing is probably fine; the course is out of date. Both IDs are Claude Sonnet 3.5 models, and they followed one shared timeline. Anthropic deprecated them on August 13, 2025, which meant they still worked but were no longer recommended. It retired them on October 28, 2025, and requests to retired models fail. The same replacement, `claude-sonnet-5-5`, is recommended for the two of them, so use that ID wherever a lesson names either Claude Sonnet 3.5 model.